**Allergies only come up in a small share of our shopping conversations. Going by frequency, that information belongs in a skill, correct?**

No. Anthropic's September 2, 2026 commerce agents guide uses frequency as the main factor in choosing between the system prompt and a skill, but critical instructions always go in the system prompt. It lists safety and legal rules, brand constraints, and key user facts, with allergies as the example of such a fact.

Frequency decides the placement of features. Product search lives in the prompt because nearly every session touches it. Skills, which are instructions loaded into the main agent at the cost of a model turn, carry the long tail of features.